**Tenant usage keys** is the setting in the Claude for Government tenant admin portal that a tenant administrator turns on before creating a tenant usage key, the beta key that reads usage and estimated cost across organizations. It is found at **Settings > Config**, under **Admin Console**. The administrator expands **Tenant usage keys**, turns on its switch, and clicks **Save changes**. An administrator who doesn't see the setting should contact their Anthropic representative.